No data for a variant is what the claude-api skill's report builder ends up with when it cannot find that variant's per-case rows. Those rows record how the Claude app scored on each eval case, along with tags and perf metrics such as `tool_calls`. The requirement covers the original version in `baseline` just as much as later versions in `v1`, `v2` and onward. The runner produces the rows, one JSON object per case, in a file named `results.jsonl`.